`claude plugin uninstall <plugin> [options]` is the Claude Code shell command that removes an installed plugin from one scope; `remove` and `rm` are aliases for `uninstall`. The `-s, --scope` flag picks the scope, which names the settings file written to. It takes `user`, `project` or `local` and defaults to `user`.

```bash
claude plugin uninstall formatter@my-marketplace --scope project
```

This prints `Successfully uninstalled plugin: formatter (scope: project)`. In a terminal the word `Successfully` is left out; it stays when stdout or stderr isn't a terminal.